Priya is writing a Python preview pane for a library catalogue. As Claude streams the arguments for a tool that saves a book record, she appends every fragment to a string of her own so that the pane can show everything received so far. A bug in her reset logic keeps mixing two records together.

Her hand-made accumulator duplicates something the Claude API stream already offers. Tool arguments arrive as InputJsonEvent events, and each one has two key properties. `partial_json` is a chunk of JSON representing part of the tool arguments. `snapshot` is the cumulative JSON built up from all chunks received so far.

```python
for chunk in stream:
    if chunk.type == "input_json":
        newest_piece = chunk.partial_json
        current_args = chunk.snapshot
```

Here `stream` is the streamed response. Priya reads `snapshot` for the preview pane and uses `partial_json` where she wants only the latest piece.